**The MCP client matrix**

The client matrix for the Model Context Protocol (MCP) shows the current implementation status of the OAuth Client Credentials extension across MCP clients. That extension, `io.modelcontextprotocol/oauth-client-credentials`, lets a client authenticate with a client ID and secret or a signed JWT assertion, with no browser redirect or user interaction. Because support varies by client, the matrix is what a developer consults to see where a particular client stands. Extensions remain opt-in and are never active by default.